**Briefing for portal developers: session events from the commerce-agents merchant agent**

When the merchant agent in anthropics/commerce-agents runs on the Managed Agents API (beta), the business's portal is the client of each session. A session is created at `https://api.anthropic.com/v1/sessions` with an `agent` id, an `environment_id` and `vault_ids`. The vault holds the credential for the business's MCP server and is matched to the manifest's server by URL. The portal then sends `user.message` events and reads the event stream, where three kinds of event need handling.

**`agent.message`** is assistant text, which the portal shows as chat.

**`agent.custom_tool_use`** is a call to a presentation tool, a custom tool that the portal itself executes. There are four: `present_metrics`, `present_digest`, `present_change_preview` and `present_suggestions`. For each call the portal checks the payload against `merchant_agent/tools/presentation.py` and looks up metric values, alert records and the change diff by id in its own systems. The file `merchant_agent/enrichment.py` is the reference for that join. After rendering, the portal answers with `user.custom_tool_result`. No call is exempt, including `present_suggestions`, and an unanswered call leaves the session waiting.

**`session.status_idle` with `stop_reason: requires_action`** signals that a tool marked `always_ask` is paused for confirmation. If the tool is `apply_change`, the change is already shown on a preview card. The operator's answer on that card becomes the portal's `user.tool_confirmation`, and the MCP server applies the change when the confirmation arrives. The `save_memory` tool produces the same pause, so the handler has to branch on the tool name and cannot assume that every pause is an apply.